The `tail_kept` pattern (kind `blocks_removed`) describes a Claude API history whose older turns were removed or summarized while the first message and newest turns stayed verbatim. In Python code it often looks like `summarize(messages[:-k])` plus `messages[-k:]`. Under preserved thinking, the retained turns' `thinking` blocks cannot verify without the `compact-2026-09-04` beta, though they do verify behind an on-demand compaction block. Otherwise, send `drop_block` from the compaction onward or strip that thinking as a recorded decision, never in the middle of a tool round.